**Q: I wrote a new user-facing helper for the Anthropic C# SDK and want to include a sample project and docs. What are the rules?**

New user-facing helpers in anthropics/anthropic-sdk-csharp usually come with an example. Example projects target `net8.0` and should read credentials from the environment. Each one needs adding to `examples/Anthropic.Examples.sln`, because `./scripts/build` compiles the examples through that solution and `./scripts/lint` fails if a project under `examples/` is missing from it. User documentation lives outside the repository, as CONTRIBUTING.md explains, so note in the PR what needs documenting.